**Requests failing about three months after a Docker Compose install (Claude Enterprise MCP tunnel)**

*Compose deployment, 365-day connect token, setup made the certs. Broke around day 90. Why?*

Check the server certificate first. When the setup component of the tunnel stack creates it, this certificate lasts 90 days. It identifies your proxy to Anthropic, and requests fail once it expires, however much time the connect token has left.

Who renews it depends on the deployment method. The Helm chart schedules renewal for you. With Docker Compose, scheduling renewal is your job, so an install where nobody set that up reaches the expiry at 90 days. These details assume certificates from the setup component; upkeep is different if you supply your own.